**When a Claude project fills up before the file limits**

A classic project in Claude can run out of room while it's still under its file count and storage caps. The cause is a separate limit on total content, and switching models doesn't change it. Paid plans usually fit more into a project than Claude's context window holds, since larger projects are searched automatically. To see this content limit, look at the project's capacity bar. Limits differ in the new version of projects.